"Context window" is the term for how much text a language model, such as the one Claude is based on, can look back on and refer to while it generates new text. A useful picture is working memory: the material the model has in view as it writes. The term should not be confused with training data. The large corpus a model was trained on is one thing, and the context window is another.